**`client.messages.parse()` can conceal the stop reason**

`client.messages.parse()`, a helper in the Claude Python and TypeScript SDKs, has two outcomes to plan for at `schema_enforcement_failed`, the schema mismatch stop reason on models later than Claude 5.5. Cut-short JSON makes it raise `pydantic.ValidationError` in Python or `AnthropicError` in TypeScript, and the error doesn't name the stop reason. When `content` lacks a `text` block, `parsed_output` is `None` in Python and `null` in TypeScript. Catch the error and check the stop reason before reading `parsed_output`. Alternatively, call `client.messages.create()` and check the stop reason before parsing.